Some HTTPS servers need a certificate from a certificate authority that signs with ECDSA or RSA before the Claude Desktop security change "Claude may stop connecting to some older servers". Administrators of Claude for Government and Claude Desktop on third-party (3P) can identify them with this command, using each server's name and port:

```bash
openssl s_client -connect git.example.com:443 \
  -cipher ECDHE+AESGCM -groups P-256:P-384:P-521 \
  </dev/null 2>&1 | grep -E 'Cipher is|sigalg'
```

A cipher name in the output doesn't clear the server in this case. The sign to look for is a `sigalg` value that begins with `DSA` or `dsa`.